Given a session ID such as `clls_01HxKpLmNoPqRsTuVwXyZaBc` for a conversation that ran on a user's machine, one cURL call fetches the first page of its content. The JSON reply holds `session`, `next_page` and a `data` array of messages in which nothing is masked.

```bash
curl --fail-with-body -sS \
  "https://api.anthropic.com/v1/compliance/apps/sessions/local/clls_01HxKpLmNoPqRsTuVwXyZaBc/messages" \
  -H "x-api-key: $ANTHROPIC_COMPLIANCE_ACCESS_KEY" \
  -H "anthropic-version: 2026-10-21"
```

The credential is a Compliance Access Key scoped to `read:compliance_user_data`. The route is the local session messages endpoint of the Claude Compliance API, which only Claude Enterprise organizations can use.